**Handling bugs in the code being ported**

When the Python original of toml 0.10.2's encoder emits malformed output or crashes, a TypeScript port needs a policy on whether to copy the defect. The proposed answer was to copy it exactly, have the parity scenarios assert the defective result, and hold any fix for a flagged patch after parity. Each such site would carry the marker `BUG(port): <repro>`, findable with grep like the existing TODO and PERF markers. The rule, intended for rulebook section S0, is Amendment 1 in the run1-toml difference report of Anthropic's code-migration-kit-with-claude-code repository.